Priya leads a logistics team whose repository keeps its coding conventions in one instruction file, and she wants to know whether Claude Code treats that file exactly like its own.

Her file is `AGENTS.md`, read by agents-md, a mod (a plugin made of event hooks) that ships inside Claude Code. Its README lists seven ways in which it still differs from the engine's handling of `CLAUDE.md`. They concern nested-file triggers, compaction, symlinked paths, `--add-dir`, `/memory` and `#`, external imports, and non-fork subagents.

All seven apply only to the two modes that load `AGENTS.md`: `claude-md-or-agents-md`, the default, and `claude-md-and-agents-md`. Each one is a loader fact that a plugin cannot reach through the events it has today. Priya can see which mode is set in the `/config` row "Project instructions".